A hotel's front-desk assistant builds its Claude API request body by gluing strings together from a web form. Some submissions work, while others are rejected at once with status 400.

The Claude API answers 400 `invalid_request_error` when the request itself is wrong. These causes are the ones to look for in hand-built bodies:

- The JSON in the request body is malformed, for example through an unescaped quote in a guest's note.
- A required parameter is missing: `model`, `max_tokens` or `messages`.
- A parameter has the wrong type, such as a string where an integer is expected. A form value of `"1024"` for `max_tokens` is a string and needs converting.
- The `messages` array is empty.

A 400 is not retryable, so resending the same body is pointless. The developer should produce valid JSON, include all three required parameters, convert numeric fields, and skip calls that have no messages.